**Several tool use blocks in one assistant message**

Tool use blocks are the content blocks in which Claude asks for a tool to be run, and a single Claude API assistant message can hold several of them. The Claude Cookbook tutorial on Programmatic Tool Calling (PTC), a Python guide published November 24, 2025, shows this in its regular tool calling run with `claude-sonnet-4-6`. One response contained seven content blocks. The first was text, and the other six were requests for `get_custom_budget`, a mock tool that checks for a custom travel budget, each with a different employee ID.